The SDK attaches the `managed-agents-2026-04-01` header automatically when a Claude Managed Agents (beta) environment is created, but `client.beta.files` leaves it out. That gap matters when listing one session's files, because the session filter depends on the header, and the developer has to supply `betas: ["managed-agents-2026-04-01"]` explicitly. The filter is named `scope_id`, and its typing needs at least version 0.88.0 of `@anthropic-ai/sdk` or 0.92.0 of the Python `anthropic` package. A TypeScript listing looks like this:

```ts
for await (const f of client.beta.files.list({
  scope_id: session.id,
  betas: ["managed-agents-2026-04-01"],
})) {
  console.log(f.filename);
}
```